# How environment variables route clients to a self-hosted Claude Managed Agents server

With self-hosted Claude Managed Agents, an organization runs its own server, and that server speaks the API of Anthropic's hosted Managed Agents service. Access is requested from the Anthropic account team. Members of a Claude Console organization that has access already sign in to the Claude Console and switch to that organization.

Because the API is identical, routing is the client's main concern, and it works in one of two ways.

*Clients that read the environment.* The official SDK and the `ant` CLI look up the address in `ANTHROPIC_BASE_URL` and the key in `ANTHROPIC_API_KEY`. For the quickstart stack the address is set like this:

```bash
export ANTHROPIC_BASE_URL=http://127.0.0.1:8400
ant beta:agents list
```

Once the key is also exported, the list command reaches the self-hosted server. A Kubernetes deployment relies on the same pair of variables and needs its port-forward to keep running.

*Clients that spell out the URL.* cURL and other raw HTTP requests name their destination directly. A request written for the hosted service contains `https://api.anthropic.com`, and that part must be changed to `$ANTHROPIC_BASE_URL`.

Routing by environment has a side effect: other programs read these variables too. Claude Code and `docker compose` both do, so neither should run in a terminal configured for the self-hosted server. The practical arrangement is one terminal kept for that server, in which all `ant` commands go to it, with those two programs run elsewhere.